**Linked billing spend cap: how long refusals last**

A spend cap in Linked billing (beta, Claude Platform) limits what an app can bill a customer's Claude organization each month. Once the cap starts refusing the app's Claude API requests, refusals continue until 00:00 UTC on the first day of the next month. They end sooner if the customer raises or removes the cap. A change to the cap takes about a minute to apply, so requests may not succeed at the instant the customer saves it.